A robotics firm's security engineer has been comparing screenshots to learn which GitHub repositories Claude can write to from Slack. He wants to be told when access shifts.

Claude Tag (API in beta, Claude Enterprise only) groups repository access in Bundles, and a repository change records `ccr_agent_proxy_profile_updated` in the Activity Feed. Its `github_access_changes` field carries one item for every GitHub organization with changed access.

For write access, `repos_added` and `repos_removed` give repository names, while `repo_ids_added` and `repo_ids_removed` give the GitHub IDs. For read-only status, `read_only_repo_ids_added` holds IDs of repositories that became read-only and `read_only_repo_ids_removed` holds those that stopped being so.

Long lists can be cut. His alert should check `repos_truncated` for the write access changes and `read_only_repo_ids_truncated` for the read-only ones. Each is `true` when its list was shortened, and he can then read the Bundle's repository lists directly.